Priya, a finance manager at a logistics company, has four board decks in a folder on her laptop and a browser tab open on FRED, the economic data site. Her plan for the evening is to copy revenue numbers into a spreadsheet, type GDP and inflation values next to them, and build a chart by hand.

Claude Cowork can do both halves of this in a single conversation. It reads files from her local folders and pulls live data from the web, then merges the two into one deliverable. Priya points Claude at the folder of decks, asks it to grab GDP growth and inflation for the same quarters from FRED, and requests a chart comparing her company's quarterly revenue growth with those indicators. Claude combines the internal figures and the external data into one finished output and saves it to her computer.